**What does "upload once, reference many times" mean for Claude vision?**

*Newbie here! I keep seeing this phrase about images. I have a floor plan that users ask lots of different questions about. Does it apply to me?*

It describes your case well. The Files API lets you upload the floor plan a single time and hands back an identifier called a `file_id`. After that, each message that needs the floor plan includes an image block whose source is `{"type": "file", "file_id": ...}`, and you no longer resend base64 data, the text encoding that embeds an image in the request.

Two situations call for this pattern: an image that you use repeatedly, and a wish to avoid encoding overhead. It requires a platform that isn't restricted to base64 sources, which rules out Amazon Bedrock and Claude Models on Google Cloud (Google managed).